The browser console of a self-hosted Claude Managed Agents server shows a session once you select **Sessions** and then pick the session. Visibility depends on how the session was started. One that was created with the server API key, the credential that clients use on a self-hosted server instead of a Claude API key, appears only to administrators.